# Code review: Claude Java SDK upgrade to API version 2026-10-21

**Pull request:** Move a service from v2 of the Claude Java SDK to the release that uses API version `2026-10-21`.

**Comment 1, on the interceptor that chooses its own API version.** The branch still has this:

```java
request.toBuilder()
    .putHeader("anthropic-version", version)
    .build();
```

Please change it. By the time interceptors run, the client has now added the default `anthropic-version`; in v2 the backend did that afterward. With `putHeader` we would end up with the default and our own value side by side. The correct form is:

```java
request.toBuilder()
    .replaceHeaders("anthropic-version", version)
    .build();
```

**Comment 2, on the logging helper.** It calls `getBaseUrl()` on both backends, and neither has that method anymore. For `AnthropicBackend`, `baseUrl()` returns exactly what the old getter did. For `FoundryBackend`, `baseUrl()` reports where requests go: either the base URL we set or one built from the resource, ending in `/anthropic`.

**Comment 3, on the request builder utility.** It hands an `Optional<String>` to the `HttpRequest` builder's `baseUrl`. That overload no longer exists. Unwrapping it to `null` is not a workaround, because `baseUrl(String)` does not take `null` now. Pass an actual URL. The null guard on `HttpRequest.baseUrl()` is dead code too: the method still returns a `String`, and it cannot be `null`.

**Comment 4, on the dependency list.** Our entries say MIT. The new release is under the Apache License, Version 2.0, and that applies to all `com.anthropic` artifacts, so update each entry.